A key of the form `sk-ant-admin01-...` is a Console Admin API key on Claude Platform. It is one of three credentials that can authenticate calls to `/v1/organizations/usage_report/messages` and `/v1/organizations/cost_report`. The other two are an access token carrying the `org:admin` scope and an organization-scoped personal or service account key. Those endpoints demand such credentials because they are part of the Admin API, where they form the legacy Usage and Cost API.